The Message Batches API, which queues Claude Messages requests for asynchronous processing, has stable status on three platforms, and none of them narrows the choice of model:

* Claude API
* Claude Platform on AWS
* Claude Models on Google Cloud (Anthropic managed)

On each of the three, batch processing is available for Messages API requests with all models. It is not available for Managed Agents.